**What the Update Plugin Marketplace default applies to**

Update Plugin Marketplace, a method of the Claude API's Plugins API, stores a default installation setting on one of the organization's own marketplaces through `default_installation_preference`. Every Plugin in that marketplace without a setting of its own takes the default as its organization-wide setting. The reach extends forward in time: Plugins added to the marketplace later get the default too. The Plugins API serves Claude Enterprise organizations only, excluding organizations with HIPAA readiness enabled and Claude Platform (Claude Console) organizations.